To limit which hosts a command on macOS can reach while leaving most other activity open, deny the network, allow everything else by default, and list the permitted domains. A folder such as `~/.aws` can stay write-protected under `denyWrite`. Such a setup does not prevent a command from writing files that later run unsandboxed, a shell startup file for instance. This is the "Restrict only the network" recipe of Anthropic Sandbox Runtime (srt), whose top-level `"default": "allow"` is macOS only and needs `network.default: "deny"`.

```json
{
  "default": "allow",
  "network": {
    "default": "deny",
    "allowedDomains": ["github.com"],
    "deniedDomains": []
  },
  "filesystem": { "denyRead": [], "allowWrite": [], "denyWrite": ["~/.aws"] }
}
```